`GET /v1/organizations/analytics/user_cost_report`, the legacy per-user cost report for Claude Enterprise organizations, counts only cost that is attributed to a user account. Spending with no user account behind it does not appear. Code Review usage and usage of Claude Tag (Claude in Slack) in Slack channels are two examples of what it leaves out. For all cost broken out by product, call `GET /v1/organizations/analytics/cost_report` with `group_by[]=product`.